To see how much each customer has overdue in Zoho Books, the call is `list_contacts` with `filter_by=Invoice.OverDue`. For invoice-level detail, `list_invoices` with `status=overdue`, sorted by `due_date`, returns rows holding these fields:

```
due_days, balance, customer_name, email,
reminders_sent, last_reminder_sent_date, invoice_url
```

The last field is the hosted link placed in the reminder. Delivery happens through the mail connector or as copy, since no send-reminder tool exists for Zoho Books. Anthropic's Small Business plugin uses these calls in its invoice-chase skill.